**My PDF citation says start page 1, end page 2. Does that mean the quote spans two pages?**

It refers to page 1 only. A Claude API citation of a PDF document has the type `page_location`, in which `start_page_number` is 1-indexed and `end_page_number` is exclusive. The end value is the first page outside the range.

```json
{
  "type": "page_location",
  "cited_text": "The exact text being cited",
  "document_index": 0,
  "document_title": "Document Title",
  "start_page_number": 1,
  "end_page_number": 2
}
```

The other fields describe the passage and its document. `cited_text` is the quoted text, `document_index` is the document's 0-indexed position among the request's document blocks, and `document_title` is its title.